# Design Note: Where People Keep Control in a Claude Tag On-Call Workflow

Claude Tag can diagnose paging alerts in an on-call channel and propose fixes. This note lists the points at which people decide what happens.

**The admin sets the limits.** In each channel's tool connection, Claude can do what the admin's access and permissions allow. A team that wants a person to perform rollbacks can have permissions set so that Claude writes out the rollback step for someone to run. With permissions that allow it, Claude runs the step itself.

**The on-call engineer approves the rollback.** Even where Claude is able to roll back, this workflow has it act only after the on-call engineer approves in the alert's thread. Once approved, Claude executes the rollback step in the runbook (the team's written incident procedure) through the channel's deploy connection, then confirms the recovery.

**Approval follows a check.** For a latency alert, the engineer opens two things before approving: the pull request that Claude linked and the latency dashboard. The question to settle is whether the deploy came before the latency rise.

**The fix arrives as a draft.** After the approved rollback, Claude posts its fix as a draft pull request, and an incident summary page comes with it.

**Scheduled work stays visible.** Routines are tasks that Claude runs on a schedule, such as a dashboard check or a Monday handoff. Asking Claude produces a list of the channel's routines, and any person in the channel can name one to change or disable it.